Two values that a Zoom App uses should never be hardcoded in repository files, according to the Zoom Apps SDK reference in the partner-built Zoom plugin for Claude (anthropics/knowledge-work-plugins on GitHub). Both are meant to be generated while the OAuth flow runs, and the reference files them under the heading "Runtime-only values". They are the access token and the refresh token, named `ZOOM_ACCESS_TOKEN` and `ZOOM_REFRESH_TOKEN`.